**The endpoint for link unfurls in a Zoom chatbot**

Link unfurls have their own endpoint in the Zoom Chatbot API, separate from the `/im/chat/messages` paths used to send, edit and delete chatbot messages. The request goes to a path containing a user ID and a trigger ID:

```
POST /im/chat/users/{userId}/unfurls/{triggerId}
```

In the Chatbot endpoint inventory of the Zoom plugin, a partner-built Claude plugin in Anthropic's `knowledge-work-plugins` GitHub repository, this operation carries the ID `unfurlingLink`.